**When an organization owner cannot change a setting in Claude for Government**

Organization owners in Claude for Government normally set product behavior for their members, but some settings may be reserved for the tenant. For those, the ability to make a change belongs to tenant administrators alone, and an owner who wants a different value needs a tenant administrator to make it. On the organization's Config page, reached through **Settings > Config** in the admin portal's organization view, such settings are marked **Locked by your tenant**.